**Waiting longer before retrying a 529 error**

When a request comes back as overloaded (529), Claude Code retries it with a backoff. Anyone who wants that backoff to start from a longer base delay has had a setting for it since version 2.1.292, released October 6, 2026. The setting is an environment variable with this name:

```
CLAUDE_CODE_OVERLOADED_RETRY_BASE_DELAY_MS
```